**Events keep arriving from one business unit**

A media group's owner turned off the Compliance API at the top level of the company's Claude Enterprise tenant. A developer who runs the podcast division's event collector expected it to go quiet, yet new events keep arriving.

A Claude Enterprise tenant has one parent organization, which centralizes identity, SSO, and SCIM for the linked organizations beneath it. The podcast division is a linked Claude Console organization with Enterprise Frontier Safeguards. Turning off the Compliance API for a parent organization leaves it on for linked Claude Console organizations of that kind.

While the parent's Compliance API is off, the division can still call `GET /v1/compliance/activities` to read its Activity Feed, but only with a credential restricted to its own organization. Activities that belong to the parent, such as members' sign-ins and group changes, aren't recorded during that time.